**Proposal: our own system for evaluating Agent Skills**

*Problem.* We maintain Agent Skills (instructions for Claude in `SKILL.md` files) and need to measure how effective they are. Evaluations are the source of truth for that, but there is currently no built-in way to run them. Developers can create their own evaluation system, and we propose to do so.

*Record format.* We will follow Anthropic's sample JSON evaluation, which has four fields:

| Field | Holds | Sample content |
|---|---|---|
| `skills` | The Skill under test | `"pdf-processing"` |
| `query` | The task | Extract all text from a PDF and save it to output.txt |
| `files` | Input files | `"test-files/document.pdf"` |
| `expected_behavior` | A simple rubric | Reads the PDF with an appropriate library or command-line tool; extracts every page; saves to output.txt |

Writing a record in this shape does not execute it, so running and checking the records is the work of our system.

*Hands-on testing continues.* A new Skill is tried on related use cases by a fresh Claude instance with the Skill loaded. Once a Skill exists and is being improved, that instance receives actual tasks from real workflows, not test scenarios.

*Team input continues.* An author's own usage patterns have gaps. Each author will share the Skill, watch teammates use it, and ask: "Does the Skill activate when expected? Are instructions clear? What's missing?" The answers are then incorporated into the Skill.